**Do I need to sort `components` myself before diffing two snapshots of a plugin?**

No, the Claude Enterprise Plugins API returns them in a defined order: by type (`skill`, `mcp_server`, `command`, `agent`, `hook`, `cli`), then by name within each type. Each entry is `{"type", "name", "description"}`, and the list describes the served version, the one members receive.

Handle a few cases in your diff. The whole field is `null` when components were not recorded. `description` is always `null` for MCP servers, hooks, and CLIs. And `name` depends on the type: an MCP server's `name` is its key in the manifest, a hook's is the event it runs on, and a CLI's is the executable's name.